# Exercise set: a refresh that loses access

**Scenario.** Lena administers a Google Cloud project that is already linked in Anthropic's Verification Portal for Claude Platform. She refreshes the linked account, and the portal answers “Couldn’t verify access”. Work out each answer before you read the solution.

**Problem 1.** List what could have happened to Anthropic's access.

*Solution.* Three explanations are possible. Someone removed the access, the access was set up in a way that the portal no longer accepts, or it was never set up.

**Problem 2.** Has the project lost its link?

*Solution.* No. The account stays linked while Lena repairs the access.

**Problem 3.** Put these actions in order: click **Verify**; run the setup; click **Link account**; click **I’ve granted access**; enter the account.

*Solution.* From the **Linked accounts** page, Lena clicks **Link account** and enters the same account. She runs the setup that the portal shows, clicks **I’ve granted access**, and finishes with **Verify**.

**Problem 4.** The **Linked accounts** page lists a number for the project. Should Lena copy it into the form?

*Solution.* She shouldn't. A Google Cloud project is entered by its project ID, and the listed number isn't that value.

**Problem 5.** Lena clicks **Next** and reads “Account limit reached”. What does she do, and how does that differ from the usual case?

*Solution.* Ordinarily the message means that the organization has the most accounts it can link on the selected cloud, and the account team or Anthropic support is contacted to link more. Lena isn't adding an account, so she contacts Anthropic support and states that this one is already linked.